A support engineer named Tomás is asked to reconstruct how one local session unfolded, from the first message to the last. He has the session's ID and wonders whether he will need to reverse the results to read them in the order things happened.

He won't, as long as he keeps the default. The Claude Compliance API endpoint "Retrieve local session messages" reads one local session's transcript, and its default ordering is oldest-first:

```
GET /v1/compliance/apps/sessions/local/{local_session_id}/messages
```

The earliest part of the transcript therefore comes first, and Tomás can read straight down. The `/messages` suffix matters: without it, `GET /v1/compliance/apps/sessions/local/{local_session_id}` retrieves the local session itself, while the version ending in `/messages` is the one that returns its transcript.